# Questions from an SDK maintainer about MCP SEP-2549

SEP-2549, "TTL for List Results", is a Final, Standards Track proposal for the Model Context Protocol (MCP), created 2026-04-09. It adds two caching fields to results such as those of `tools/list` and `resources/read`. `ttlMs` states how many milliseconds the response may be considered fresh, and `cacheScope` states who may cache it. The answers below describe the design as accepted, and the current MCP specification takes precedence where the protocol has since changed.

**Must the SDK supply default values for these fields?**
No. Maintainers can choose to build in defaults for the TTL and `cacheScope`, which simplifies adoption for developers, but an SDK does not need them to be compliant.

**Is there a new capability to exchange?**
There is not. Neither `ttlMs` nor `cacheScope` requires capability negotiation.

**Will servers built on earlier SDK releases stop working?**
Servers that never send `ttlMs` continue to work unchanged. The proposal leaves every existing field and behavior in place, with nothing modified or removed.

**Can a server abuse the TTL?**
A server that is misconfigured or malicious could set an excessively long value, and clients would then hold stale data for longer than desired. The proposal rates this security risk as minimal. Its reasoning is that the TTL is only a hint: a client can disregard it, or re-fetch when it suspects that the data has changed. An unexpected error on a tool call saying that the method was not found or that the parameters were invalid is one such reason to re-fetch early.

**What does that mean for the client side of the SDK?**
Clients should be designed to cope gracefully with unexpected TTL values. In practice, a client cache can keep a path for re-fetching before `ttlMs` has elapsed.